**Worked example: limiting `web_fetch` on a Bedrock agent to search results and custom tools**

A team uses the Anthropic Terraform provider's `anthropic_beta_bedrock_agent` resource to define a Managed Agents agent on Amazon Bedrock. The team wants the `web_fetch` tool to open URLs from search results, but to ignore links found in earlier fetch results and links typed into user messages. The setting for this is `tools.agent_toolset_20260401.configs.web_fetch.url_sources`, which controls the sources of fetchable URLs through three optional attributes: `client_tool_results`, `server_tool_results` and `user_input`.

```terraform
resource "anthropic_beta_bedrock_agent" "example_beta_bedrock_agent" {
  execution_identity = {
    aws_role = { role_arn = "arn:aws:iam::111122223333:role/ExampleAgentRole" }
  }
  model = { id = "us.anthropic.claude-sonnet-5-5" }
  name  = "My First Agent"
  tools = [{
    agent_toolset_20260401 = {
      configs = {
        web_fetch = {
          url_sources = {
            server_tool_results = {
              except = { tools = [{ name = "web_fetch" }] }
            }
            user_input = { none = {} }
          }
        }
      }
    }
  }]
}
```

Here `server_tool_results` departs from its default of "all" by using an `except` list. That attribute also accepts "none" or an `only` list, and a listed name must be "web_search" or "web_fetch". Because `except.tools` names the tools whose results do not contribute, `web_fetch` results are left out while `web_search` results still supply URLs.

An `except.tools` list, under either `server_tool_results` or `client_tool_results`, holds 1 to 128 entries with distinct names. To stop excluding `web_fetch` later, the team would switch to "all", since emptying the list would be rejected.

Setting `user_input` to "none" overrides its default of "all" and means that the text of user messages contributes no fetchable URLs. The configuration omits `client_tool_results`, whose default is "all".